**Confirming the signature and provenance of MCP tunnel artifacts**

Each artifact of a Claude Enterprise MCP tunnel release gets two checks in cosign 3 or later, against the same signing identity and OIDC issuer. For the Helm chart they look like this:

```bash
REF=us-docker.pkg.dev/anthropic-public-registry/charts/tunnel@<chart-digest>
set -- \
  --certificate-identity-regexp '^https://github\.com/anthropics/(mcp-gateway|tunnel)/\.github/workflows/publish\.yml@refs/heads/main$' \
  --certificate-oidc-issuer https://token.actions.githubusercontent.com
cosign verify "$@" "$REF"
cosign verify-attestation --type slsaprovenance1 "$@" "$REF"
```

Repeat the pair for `us-docker.pkg.dev/anthropic-public-registry/images/tunnel-gateway@<gateway-digest>` and `us-docker.pkg.dev/anthropic-public-registry/images/tunnel-client@<client-digest>`. Replace every placeholder with its `sha256:` digest from the MCP tunnel releases page. The signature check is `cosign verify`, and the provenance check is `cosign verify-attestation`.